**Glossary: terms of the model × effort walk, with measured cases**

The model × effort walk is a procedure for finding the cheapest Claude configuration that still meets an eval's quality bar. The examples come from replaying two measured migrations, one on an ordinary-workload eval and one on a frontier-hard eval.

**Cell.** One pairing of a model tier and an effort setting.

**Floor.** The minimum eval score, registered before round 1.

**Entry cell.** The first probe: the highest cost-plausible new-generation tier at low effort. It cleared the floor on the ordinary-workload eval. On the frontier-hard eval it missed, and the same tier passed only at medium effort.

**Incumbent.** The passing cell that later candidates must undercut on cost. A lower price does not displace it unless quality holds too: the frontier-hard mid tier at medium effort was cheaper than the incumbent and failed badly.

**Promotion rule.** A cell whose margin over the floor lies inside the noise bar (the eval's run-to-run variation) runs a second time before it becomes the incumbent. The frontier-hard medium-effort pass had a margin of one point, and that identical configuration later scored 6 of 20.

**Step down.** The move to a lower tier after a pass. In the frontier-hard replay it lands on the mid tier at low effort, a cell that the real program skipped although it projected cheaper than the cells the program ran.

**Pruning.** Leaving a cell unrun because it projects above the incumbent's cost. The replay prunes the frontier-hard mid tier's high-effort cell; the real program spent money to discover that price.

**Quality probe.** A declared run that measures the ceiling, since the walk never fires the expensive corner itself. In the ordinary-workload replay, which finds the winner in two cells and then tries one tier lower, the real program's frontier-tier run fills this role.